**Q: What does my `package-lock.json` need to satisfy for a Claude plugin directory submission? We're Verified and pinning our MCP server's npm packages.**

In the npm lockfile form, where the MCP server starts with `npx -y <package>@1.2.3`, the committed `package-lock.json` has to meet all of these conditions:

- Every package, development packages included, comes from the public npm registry with one sha512 hash.
- The file is under 2 MiB.
- It contains no Git conflict marks.
- It's the only lockfile.
- It's in version 2 or 3 and matches `package.json`.
- There are no `workspaces` or `bundleDependencies`, and no `node_modules` or settings file such as `.npmrc` beside it.

Conflict marks and a neighboring `node_modules` folder are blocking findings in the developer portal, even for an organization with Verified status.